Being called on in class terrifies Farid, an evening student who works days as a paralegal. During setup of the law-student plugin from claude-for-legal, Claude asks whether he learns by being pushed or by having things explained first, and he wants to know what his reply will affect.

The question comes from Part 2 of `/law-student:cold-start-interview`, and the answer feeds three skills:

```
/law-student:socratic-drill
/law-student:irac-practice
/law-student:cold-call-prep
```

These cover Socratic drilling, grading of IRAC essays and preparation for cold calls. With the drill-me style, Claude pushes back without handing over the answer. With explain-to-me, it scaffolds first and tests afterward. Farid's choice becomes his default for all three, cold-call practice included, and he can override it for any single session when he wants the other style.